# How to Check a Draft Against the Inbox-Manager Rules

The file `reference/reply_drafting.md` belongs to the inbox-manager skill of Anthropic's Small Business plugin, found in the anthropics/knowledge-work-plugins repository on GitHub. It instructs Claude on drafting email replies that a business owner sends as their own. Four checks drawn from it can be applied to any draft.

1. **Find the answer.** It should come first. Customers ask specific things, and a draft that leads with pleasantries and buries the answer is one the owner rewrites.
2. **Compare lengths.** The reply should match the incoming email, with one line answering one line. Extra padding wastes time and makes the message read like a template.
3. **Look for an apology about timing.** It belongs only if the owner is genuinely late. The skill's reasoning is that customers who see a reflexive apology in every reply learn to expect slowness.
4. **Scan for banned lines.** These phrases are tells that someone other than the owner wrote the message:
   - "I hope this email finds you well"
   - "Just circling back"
   - "Just following up"
   - "Touching base"
   - "Per my last email"
   - "I wanted to reach out"
   - "Please don't hesitate to reach out"
   - "At your earliest convenience"
   - "As per our discussion"

One condition modifies the fourth check. If the owner's voice profile, the shared record of how that owner writes, names its own never-dos, those come ahead of the skill's list.

This sample from the skill passes all four checks:

```
Hi Marisol,
Yes — the filter size for that unit is 20x25x1. Any hardware store carries it.
Swap it every three months and you'll be fine.
Thanks, Ray
```